**Q: I want Claude Mythos 5 to look at a network diagram and send back a redrawn picture of it. Possible?**

Half of that works. Claude Mythos 5 takes both text and images as input, so you can send the diagram along with your question. Its output is text only, which means the reply will be written content such as a description or a list of suggested changes, and not an image.

There is plenty of room for supporting material. The context window on Claude Mythos 5 is 1M tokens, and a response on the synchronous Messages API can run up to 128K output tokens. Access to the model requires your organization to be verified through one of Anthropic's verification programs.